**Can I make a Claude API key that stops working after a while?**

*I'm just getting started and would like a key that doesn't live forever. Also, will my team's older keys suddenly expire?*

You can set an expiration at the moment you create the key. This has been available since July 8, 2026, for both API keys and Admin API keys, which you create in the Claude Console on the API keys page (platform.claude.com/settings/keys) and the Admin keys page (platform.claude.com/settings/admin-keys). The options are a preset, a custom duration, or **Never**. Your team's older keys are fine: keys that already existed when the feature launched are unaffected by it.